`credential_host_in_use` is a Claude API beta error code sent with HTTP status 409. It means `allowed_hosts` covers a host that a read-only credential of the Bundle also covers; a Bundle is the resource that holds credentials. Its details object, `BetaCredentialHostInUseErrorDetails`, has two fields, and `credential_id` holds the read-only credential's identifier, starting with `apc_`:

```
credential_id: string
error_code: "credential_host_in_use"
```